Researchers who still needed one retired Claude model on the API could ask for continued access through the External Researcher Access Program. For other callers, all requests to it returned an error from January 5, 2026, and the suggested move was to Claude Opus 4.5, which was significantly more intelligent and cost one third as much. The retired model was Claude Opus 3 (`claude-3-opus-20240229`). It should not be confused with Claude Haiku 3.5, which had its deprecation announced on December 19, 2025.